**I assume that once I ask Windsor.ai for Paid Media to build a campaign, it goes live and starts spending right away. Correct?**

No. According to the plugin's listing in the Claude marketplace, new campaigns, ad sets and ads start paused or as drafts, so a freshly created campaign is not running at the moment it is made. The listing describes a second safeguard as well: Claude asks you to confirm each change the plugin makes to an ad account. That confirmation is stated for the plugin's changes as a whole, which include budget settings, pausing and enabling, and edits across Google Ads, Meta Ads, LinkedIn Ads, TikTok Ads, Microsoft Ads and Amazon Ads.